**Q: I thought Claude Code used its own special coding model and that I was stuck with it once a session started. Am I wrong?**

Both beliefs are mistaken. Claude Code runs on the same models as the Claude app, and you can switch between them in the middle of a session. Type this command in your session and pick a model:

```
/model
```

That lets you match the model to the task in front of you. Sonnet is the recommended default for everyday feature work, bugs, tests, and reviews. Opus suits large refactors, complex debugging, and high-stakes changes, while Haiku suits quick questions, formatting, and mechanical edits where speed wins.